"What will it cost us, and who has to approve it?" asks the operations head of a podcast-hosting service when a backend developer proposes pulling the team's daily Claude Code activity into an internal report. The company has a Claude Console organization on the Claude API.

The first answer is nothing: the Claude Code Analytics API, which reports daily per-user Claude Code metrics, is free for Claude Console organizations on the Claude API. The second answer has two parts. The organization needs access to the Admin API, because the Claude Code Analytics API belongs to it. An organization admin must also create the credential, a Console Admin API key, on the Admin keys page in the Claude Console at https://platform.claude.com/keys/admin-keys. If the developer does not hold the organization admin role, the next step is to ask someone who does.